A backend engineer has spent months patching the same gap in the Model Context Protocol (MCP) inside her own server, and she wonders where fixes like hers become part of the protocol for everyone. She needs a body that ships results.

MCP working groups are that kind of body. A working group delivers concrete outcomes such as SEPs, extensions, and code. Each group runs under a charter, which sets three things: the group's scope, its leads, and its operations. Because the charter fixes the scope, it tells her whether her problem belongs to a given group and who leads the work there. The MCP community page "Working groups and interest groups" explains how groups work and how to join or form one, and the charter template covers submitting a charter.